**Controlling what users read in plugin listings**

To change the text Claude Code shows for a plugin in listings and details, a marketplace maintainer can set it on the plugin's `marketplace.json` entry. Users then see that value, before install and after, even if the plugin's `plugin.json` holds a different one. Anything the entry omits falls back to `plugin.json`. This rule covers the seven display fields: `displayName`, `description`, `author`, `homepage`, `repository`, `license`, and `keywords`.

```json
{ "name": "formatter", "source": "./plugins/formatter", "displayName": "Code Formatter" }
```